A freight-tracking startup runs Claude through Claude Platform on AWS. An engineer copies a script written for a direct Claude API account, which creates a separate environment for each team, and starts looking for a Claude Console admin key to paste into it.

On that platform the script needs different settings. The script calls the Admin API, which manages workspaces, the units that separate projects, environments or teams within an organization. On Claude Platform on AWS, those workspace management calls go to the platform's own base URL and authenticate with the platform's credentials instead of Claude Console Admin API credentials.

Claude Models on Google Cloud (Anthropic managed) follows the same rule: use that platform's base URL and credentials. The engineer should therefore change two things in the script, the address it calls and the credentials it sends.